Nightly occupancy summaries for a parking-garage operator come from an agent that a Java service sets up. The developer wants different settings for the agent's URL fetching than for its other abilities, and is looking for a generic class that takes a tool name as a string.

The Java SDK for Claude Managed Agents works by type instead. A per-tool override on `agent_toolset_20260401` is built from that tool's own config class and handed to `.addConfig(...)`. For `web_fetch`, with the settings going where the dots are:

```java
.addConfig(BetaManagedAgentsWebFetchToolConfigParams.builder()...build())
```

The result is one entry in the toolset's `configs`, which overrides `default_config` for that tool. Each of the eight built-in tools has such a type, so an override for `bash` uses `BetaManagedAgentsBashToolConfigParams`. Java code written when all tools shared one config type must be updated to this style.